**Q: My ticket says "integrate with Claude Platform on AWS" from our Java backend. Since it's Amazon, I added the Bedrock artifact. Right one?**

No. In the Anthropic Java SDK, Claude Platform on AWS has its own artifact, `anthropic-java-aws`, and `anthropic-java-bedrock` is a different one. Replace the Bedrock line with `anthropic-java-aws`. Leave the main `anthropic-java` dependency in place, because a platform artifact is added alongside it, and give both the same version. With Gradle and version `3.24.0`, the result is:

```groovy
implementation("com.anthropic:anthropic-java:3.24.0")
implementation("com.anthropic:anthropic-java-aws:3.24.0")
```

A Maven build follows the same rule: two dependencies, one version number.